Not every company wants its Claude API spending charged to a credit card. Being billed by invoice is possible, and so are other payment methods, but these are arrangements open to enterprise customers. Standard Claude API accounts pay with major credit cards and manage them on the Claude Console's Billing page at `platform.claude.com/spending/billing`.